A regulatory affairs consultant works for one client that makes surgical hardware and another that makes pills. She wonders whether a single protocol-drafting tool can serve both, and how it knows which kind of product she means.

The clinical-trial-protocol skill in Anthropic's anthropics/healthcare repository supports medical devices (the IDE pathway) and drugs (the IND pathway). Its initialization file, the Clinical Trial Initialization Skill, instructs Claude in Step 1 to settle the intervention type first, with this prompt:

```
Is this a clinical trial protocol for:
1. Medical Device
2. Drug/Pharmaceutical

Please select (1 or 2):
```

The answer comes first because Step 2 asks a different set of questions for each type. For the hardware client she selects 1, and for the pill maker she selects 2. The choice is later saved as `intervention_type`, with the value `"device"` or `"drug"`.